**Does API usage get billed to a Claude subscription?**

No API usage from the linked Claude Console organization is charged to a subscriber's Claude plan. A Max, Ultra, or Team subscriber who makes API calls through that organization will not have the usage billed to the plan. This rule covers the Console organization linked for monthly API credits, which is also where those credits are displayed, on its Settings > Billing page.